Bao, who builds mobile backends, is writing a test for Anthropic's Ruby SDK in which a request fails and the client tries again. He doesn't want the suite to sit through the waiting time between attempts.

It doesn't have to. The `CLAUDE.md` guide in anthropic-sdk-ruby says retry paths don't really sleep in tests, because `Kernel#sleep` and `Time.now` honour two thread variables, `:mock_sleep` and `:time_now`. The guide's instruction is to set the first of these in `setup` whenever a test can retry:

```ruby
def setup
  Thread.current.thread_variable_set(:mock_sleep, [])
end
```

With `:mock_sleep` set on the current thread, Bao's test runs through the retry path without really sleeping, while `:time_now` is the variable that `Time.now` honours.